**My iPhone app uses App Attest with Claude. Last I checked I couldn't reach Opus 5.6 that way. Has anything changed?**

It changed on January 5, 2027. From that date, iOS and macOS apps that use App Attest can call Claude Opus 5.6 as well as Claude Fable models. Your iPhone app qualifies as an iOS app using App Attest, and a macOS app that uses App Attest gets the same access.

The model ID for Claude Opus 5.6 is `claude-opus-5-6`, and Claude Fable 5.2 is `claude-fable-5-2`. Anthropic recommends Claude Opus 5.6 as the starting point for most workloads and Claude Fable 5.2 for demanding reasoning and long-horizon agentic work.